An app that went live for your Claude Console organization alone may never have been approved by Anthropic, and that shapes how you open it. An approved Sign in with Claude OAuth app (beta) with its homepage on a proven domain can move to **Any Claude user**. An unapproved one takes a longer route, during which members may be unable to sign in. List as many as 10 members in **Test users** first, save the new audience, and publish. Under **Who can link**, that audience is called **Test users only**.